**Dropped `environment_id` from my update payload so the channel would fall back to the workspace's. Old value's still there. Bug?**

That's intended. In the Claude Tag API (beta, Claude Enterprise only), a setting left out of the `settings` object keeps its stored value. Clearing takes an explicit `null`, after which the Slack channel or workspace inherits the setting again:

```json
{
  "settings": {
    "environment_id": null
  }
}
```

For `instructions` there is a second way: sending blank text clears them too. Two cases don't follow the plain `null` rule, so check them separately before clearing: `reply_mode` has rules of its own, and so does a restricted pool, which matters if your `environment_id` points to one.